# Worked example: sizing a Claude Code self-hosted runner fleet

A team is planning a self-hosted environment for Claude Code cloud sessions (public beta on Team and Enterprise plans, off by default). Runners are the processes the team deploys to execute sessions. At peak, the team expects five developers to start their own sessions, while eight people message one Claude Tag agent in Slack channels.

**Step 1: identify the owners.** When a user starts a session, that user's account owns it, which gives five owners. Claude Tag channel sessions have no user account attached, so the Claude Tag agent that started the session is the owner, no matter who sent the Slack message. The eight Slack users therefore add one owner.

**Step 2: apply the locking rule.** A runner locks to the owner of the first session it picks up and runs up to `--capacity` concurrent sessions for that owner alone. Raising `--capacity` doesn't let one runner serve two developers. The minimum fleet equals the number of simultaneously active owners: 5 + 1 = 6 runners.

**Step 3: decide how runners become available again.** With `--drain-grace-sec` at its default of `0`, a runner exits once its active sessions finish. An orchestrator such as Kubernetes can then restart it with a fresh disk, ready for any owner. A positive value keeps it polling the locked owner's queue for that many seconds first. This lifecycle keeps each owner's checked-out code isolated without the runner having to delete disk state between owners.

**Step 4: note the shared runner.** If the runner locked to the Claude Tag agent has `--capacity` above one or a positive `--drain-grace-sec`, it serves sessions that different people started.